**Q: With automatic negotiation in rmcp, how can my Rust client tell which MCP version it ended up on?**

Read it from the session's peer info. In a Rust Model Context Protocol client built on rmcp, `session.peer_info()` gives an optional value with a `protocol_version` field, which holds the negotiated version. The Rust client in the 2026-07-28 "Build an MCP client" tutorial converts that to a string and substitutes `"unknown"` when no peer info exists. After connecting, it prints the version together with the server's tool names:

```rust
let protocol_version = session
    .peer_info()
    .map(|info| info.protocol_version.to_string())
    .unwrap_or_else(|| "unknown".to_string());
println!("Connected over protocol {protocol_version} with tools: {tool_names:?}");
```

`tool_names` is a `Vec<String>` collected from `session.list_all_tools()`. The printed line is useful with `ClientLifecycleMode::Auto`, which probes for `2026-07-28` and falls back to `2025-11-25`.